Model support for the Claude API code execution tool, which runs Bash commands and file operations in a sandbox, spans 20 model IDs:

- Fable: `claude-fable-5-2`, `claude-fable-5-1`, `claude-fable-5`
- Mythos: `claude-mythos-5-2`, `claude-mythos-5-1`, `claude-mythos-5`, `claude-mythos-preview`
- Opus: `claude-opus-5-6`, `claude-opus-5-5`, `claude-opus-5`, `claude-opus-4-8`, `claude-opus-4-7`, `claude-opus-4-6`, `claude-opus-4-5-20251101`
- Sonnet: `claude-sonnet-5-6`, `claude-sonnet-5-5`, `claude-sonnet-5`, `claude-sonnet-4-6`
- Haiku: `claude-haiku-5-5`, `claude-haiku-4-5-20251001`

For Claude Mythos Preview, the tool is supported on the Claude API and Microsoft Foundry.